**Q: I'm writing the client for a backend that copies the `requireScopes` example from the Zoom plugin. Which error responses should I expect?**

The example `requireScopes` Express middleware in the Authorization Patterns reference of the Zoom plugin for Claude sends three error responses:

- 401 with error `unauthorized` when no access token is provided.
- 401 with error `invalid_token` when the token lookup fails with a 401, with the message "Token is invalid or expired".
- 403 with error `insufficient_scope` when the token is missing scopes (named OAuth permissions) that the route requires.

The 403 body carries three extra fields:

```javascript
return res.status(403).json({
  error: 'insufficient_scope',
  message: 'Token missing required scopes',
  required_scopes: requiredScopes,
  missing_scopes: missingScopes,
  your_scopes: tokenScopes
});
```

Any other error is passed on with `next(error)`.